Storage setup and Safety Case delivery are two parts of Enterprise Frontier Safeguards (EFS) where Amazon Bedrock departs from the Claude Platform pages. For storage, a platform serving Claude to end customers works through AWS, saving a bucket and key on each customer's project with `aws bedrock put-project-data-retention-storage`. For Safety Cases, which are raised when automated review finds possible misuse, files are the only delivery form. Each Case file appears in the bucket under `review-cases/` and lists the flagged transcripts.